# Review notes: values prepared for a tunnel connector

An administrator drafted the following **Tunnel OAuth configuration** values for a Claude Enterprise connector. The MCP server is reached through an MCP tunnel, and the plan is dynamic client registration. The authorization server's metadata lists no `offline_access` scope.

```text
Issuer:                 https://sso.example.corp:8443
Authorization endpoint: https://sso.example.corp/authorize
Token endpoint:         https://sso.example.corp:8443/oauth/token
Registration endpoint:  https://auth.abc123.tunnel.anthropic.com/oauth/register
Requested scopes:       openid docs:read docs:write
```

**Token endpoint needs a change.** Its port differs from the authorization endpoint's, so the origins (scheme, host, port) don't match. Because Claude sends the token exchange and client credentials there, the token and registration fields take only URLs under `tunnel.anthropic.com` or on the authorization endpoint's origin, and the latter must be public and reachable by Claude. Use `https://auth.abc123.tunnel.anthropic.com/oauth/token`.

**Requested scopes needs a check.** Suppose the MCP server's `401` response names only `openid` and `docs:read`. Claude registers those two, so `docs:write` falls outside the registered set. The protected-resource document's `scopes_supported` counts only when the `401` names nothing. To keep `docs:write`, switch to your own OAuth client and clear the registration field.

**The handover is incomplete.** The Owner also needs the connector URL, which is the MCP server's tunnel hostname plus its path, along with the authentication settings and any client ID. The Owner adds a custom connector (type **Web**, if asked) in claude.ai under **Organization settings > Connectors**, sets the **Sign-in method** to OAuth, opens **Advanced** when present, and enables the setting under **OAuth client**.